Tomás, a workspace administrator at a marketing agency on Claude Enterprise, wants to help a copywriter fix a plugin she built for herself. In claude.ai's admin settings he can't see all of its files, so he has been asking her for screenshots.

The Download Plugin Version Archive endpoint in Anthropic's Plugins API gives him the whole stored `.zip`. A key with any of its three read scopes (`read:plugins`, `read:org_audit` or `read:compliance_org_data`) can download the files of plugins in members' personal marketplaces, including files that claude.ai's admin settings do not show. The last scope works only while the Compliance API is enabled.

Tomás calls `GET /v1/organizations/plugins/{plugin_id}/versions/{version}/content` with the two IDs. Such a download can appear on the Compliance API activity feed. Organizations with HIPAA readiness enabled cannot use the Plugins API.